On the Team plan, silencing Claude Tag in channels shared with another company through Slack Connect is done with the guest setting. Choose **Restrict** for **How should Claude work in channels with guests** on the **Advanced** tab of the **Slack** page under **Claude's access > Channels**, then on every workspace or channel page holding a value of its own. As a side effect, guest channels covered by those pages stop getting replies. Sign-in isn't always required in these shared channels for either company's people, which is why **Restrict to your organization** isn't the control to rely on.